**A newer feature refuses a months-old login**

Priya, a data engineer, signed in to Claude Code months ago and has not signed in again since. After trying a newer feature, she sees this error and wonders whether she has to wipe her login and start over:

```text
OAuth token does not meet scope requirement: user:profile
```

A scope is a permission attached to the token that Claude Code stores when you sign in. This message means Priya's stored token predates a permission scope that the newer feature needs, here `user:profile`.

The fix is one command inside Claude Code:

```text
/login
```

Running `/login` gets a new token that carries the current scopes. Priya doesn't need to log out first; she can run it directly from her signed-in session.